**Telling apart three IONOS names in the Claude marketplace: a comparison**

Three similar names appear on one Claude marketplace listing, and each refers to a different thing.

| Name | What it is | What the listing says about it |
|---|---|---|
| IONOS Cloud MCP | The plugin | "Inspect and manage IONOS CLOUD infrastructure via MCP" |
| IONOS Cloud | The connector included in the plugin | "Runs on your computer" |
| IONOS CLOUD | The name attached to the infrastructure | It is what gets inspected and managed |

The longest name belongs to the plugin. IONOS Cloud MCP is the entry that a person finds in the Claude marketplace, and its stated job is the inspection and management of IONOS CLOUD infrastructure by way of MCP.

Dropping "MCP" from that name gives the connector. IONOS Cloud is the component shown under "What's included" for the plugin, where it is marked as a connector. The place where it runs is the user's computer.

With CLOUD in capitals, the name appears in the plugin's one-line description, where it identifies the infrastructure that the plugin works on.

Someone asked which part runs on the user's machine would answer with the IONOS Cloud connector. Asked which marketplace plugin contains that connector, the same person would answer IONOS Cloud MCP.